Dmitri has used the standalone httpx-aiohttp library in a hobby project, where a plain failed connection was labeled as a timeout. Now he is reading the Anthropic SDK for Python, which bundles a copy of httpx-aiohttp 0.2.0, and he assumes that the same labeling applies.

The SDK's copy differs on this point. In the vendored `transport.py`, under `src/anthropic/_vendor/httpx_aiohttp/`, the `AIOHTTP_EXC_MAP` table translates aiohttp exceptions into httpx exceptions. Its entry for `aiohttp.ClientConnectionError` maps to `httpx.ConnectError`. Upstream httpx-aiohttp, the original project, maps that same exception to `httpx.ConnectTimeout`.

Anthropic PBC made this change so that a connection that fails without timing out is not reported as a timeout. It applies to the aiohttp-backed transport behind the SDK's `DefaultAioHttpClient`, and it is one of two entries in the table that Anthropic PBC changed.